In detection, classification and retrieval evals built on the Claude API, "none" is often a legitimate result. That creates a trap: a runner crashing on every single input can earn the same score as one that searched carefully and reported "no vulnerabilities found". It happens when empty, crashed, truncated or unparseable outputs share a label with asserted negatives. The grader has to give the two situations different labels, a rule summarized as "no answer" is not "negative answer."